**When a separate plugin repository gets an authenticated clone**

Suppose a git-hosted marketplace for Claude Desktop on 3P is on `github.com` and lists two plugins from other repositories, one on `gitlab.com` and one on `github.com` under a different owner. Neither clone uses the marketplace's credential. The first fails the same-host rule, and the second fails the same-owner rule that applies on hosts many organizations share. Only a plugin repository that meets the applicable rules is cloned with the marketplace credential.